Isolated test requests cannot show whether skipping the history upload helps a Claude API application, because every follow-up call on a message thread must have the last response's ID. The comparison therefore has to play out complete conversations, either through an eval or through timing built into the application. Both sides of the comparison, threaded and unthreaded, should have prompt caching switched on.